`{"type": "agent", "id": "agent_abc123", "version": 1}` is the object form of an agent reference on `POST /v1/sessions` in Claude Managed Agents (beta `managed-agents-2026-04-01`). Its `type` is `"agent"`, its `id` names an agent that already exists, and its `version` is a number. The same `agent` field also takes a bare ID string. Both forms are shown here as they appear in the request body:

```json
"agent": { "type": "agent", "id": "agent_abc123", "version": 1 }
```

```json
"agent": "agent_abc123"
```